Contributors to the MCP Governance Working Group who cannot create a pull request on the Model Context Protocol specification repository still get their governance doc edits submitted: they draft in a fork or a working-group-owned repository, and a colleague in the group opens the pull request, naming them as author. That colleague has to be a member of the `modelcontextprotocol` GitHub organization, since pull request creation there is restricted to its members.